Once a backup of self-hosted Claude Managed Agents has been loaded into `${POSTGRES_DB}_restored` on Docker Compose, it needs the live database's name so that connection settings stay valid. A single command handles both renames and keeps the previous data as `${POSTGRES_DB}_upgraded`. It sends two `ALTER DATABASE` statements through `psql` in the `postgres` container, which supplies the two variables itself:

```bash
docker compose exec -T postgres sh -c 'psql -U "$POSTGRES_USER" -d postgres \
    -c "ALTER DATABASE $POSTGRES_DB RENAME TO ${POSTGRES_DB}_upgraded" \
    -c "ALTER DATABASE ${POSTGRES_DB}_restored RENAME TO $POSTGRES_DB"'
```